Section 7.3, Lost to Follow-Up, is part of `FDA-Clinical-Protocol-Template.md`, an asset of the clinical-trial-protocol skill in the anthropics/healthcare GitHub repository. The template is a suggested format for Phase 2 and 3 trials funded by the National Institutes of Health (NIH) and run under an FDA Investigational New Drug (IND) or Investigational Device Exemption (IDE) application. Section 7.3 defines participants as lost to follow-up "when they stop reporting to scheduled study visits and cannot be reached to complete all protocol-required study procedures."